While writing tests for a team's Zoom App, a QA engineer needs a fake version of the reply that Zoom sends once sign-in succeeds. He wants the field names right so the parsing code is tested against a realistic shape.

The reply comes from the token endpoint, `POST https://zoom.us/oauth/token`. The Zoom Apps SDK OAuth reference in the Zoom plugin, kept in Anthropic's knowledge-work-plugins repository, shows it as follows:

```json
{
  "access_token": "...",
  "token_type": "bearer",
  "refresh_token": "...",
  "expires_in": 3600,
  "scope": "zoomapp:inmeeting"
}
```

His mock needs five fields. The `access_token` has the `token_type` "bearer". The `refresh_token` is what the app uses to get new tokens. The `expires_in` value is 3600 seconds, which matches the 1-hour life of an access token. The `scope` in the example is `zoomapp:inmeeting`, the scope for in-meeting functionality.